**I'm new to running our Claude Team workspace and people want plugins. How do I switch them on?**

You need to be an owner of the Team or Enterprise organization. Then:

1. Go to Organization settings > Library > Policy and turn on Cloud code execution and file creation if it's off. Plugins require it.
2. Turn on Skills. This setting is renamed Plugins on November 30, 2026, so look for that name afterward.

There's a warning for organizations that use the HIPAA configuration: the BAA doesn't cover connectors, plugins, or skills, and that stays true after an owner turns them on. Keep protected health information (PHI) out of them.